**Q: A teammate told me our iOS app has to pass its lifecycle events along to the Zoom Contact Center SDK, things like becoming active or terminating. Is that true, and where do they go?**

Your teammate is right. On iOS, the integration should forward app lifecycle callbacks to `ZoomCCInterface`. That instruction comes from the Contact Center runbook in the partner-built Zoom plugin in Anthropic's knowledge-work-plugins repository, which lists it among its cleanup checks.

The runbook names two callbacks, `appDidBecomeActive` and `appWillTerminate`. It gives them as examples and ends the list with "etc.", so they are not the complete set of callbacks to forward.